**My budget still says $10 in and $50 out per million tokens. Valid after we upgrade from Claude Mythos 5.1?**

Those figures belong to Claude Mythos 5.1 and Claude Fable 5.1. Their successors are cheaper per token on both sides. Claude Mythos 5.2 charges $8 USD per million input tokens and $40 USD per million output tokens, which is $2 less for input and $10 less for output. Claude Fable 5.2 has exactly those prices as well, so choosing between the two 5.2 models doesn't alter the rate. As a quick check, one million input tokens plus one million output tokens came to $60 on the 5.1 models and comes to $48 on the 5.2 models at standard rates.